**Q: If I leave `speed: "fast"` on my `claude-opus-4-7` requests, they'll just run at standard speed like Opus 4.6 does, right?**

They won't. Fast mode was removed for Claude Opus 4.7 on July 24, 2026, and requests to `claude-opus-4-7` with `speed: "fast"` return an error. Claude Opus 4.6 falls back to standard speed in that situation, but Claude Opus 4.7 does not.

The removal applied only to fast mode: Claude Opus 4.7 itself stayed available at standard speed, so taking out `speed: "fast"` is the fix if you want to keep that model. To continue using fast mode, migrate to Claude Opus 5 or Claude Opus 4.8.